At 3 AM no employee of the textile importer is logged in, so whose identity starts the agent that reconciles shipping manifests? The developer, working on Claude Platform on AWS, needs an answer before he can grant anything.

With Managed Agents scheduled deployments (beta) on Claude Platform on AWS, each run creates its session as an IAM role in the company's own AWS account. The role is the one given in `execution_identity` when the agent was created. Its permissions have to allow three actions:

- `aws-external-anthropic:CreateSession`
- `sts:GetWebIdentityToken`
- `sts:TagGetWebIdentityToken`

These cover what the role itself may do. Two other requirements are separate. The trust policy must let `aws-external-anthropic.amazonaws.com` call `sts:AssumeRole` and `sts:SetSourceIdentity`, and the principal that sets the role on the agent needs `iam:PassRole` on it.